A developer who wants to try legal summarization with Claude before loading their own contracts can use a public document. Anthropic's Python example works on a sublease agreement originally published on sec.gov, which also appears in the Claude Cookbook's summarization recipe. With `url` pointing at the raw GitHub copy, two lines fetch the PDF and hold it in memory:

```python
response = requests.get(url)
pdf_file = BytesIO(response.content)
```

The copy lives in the `anthropics/claude-cookbooks` repository under `capabilities/summarization/data/`, where it is named `Sample Sublease Agreement.pdf`.